**The deployment run object (`BetaManagedAgentsDeploymentRun`)**

`BetaManagedAgentsDeploymentRun` is the record that the Claude API's beta Managed Agents endpoint `GET /v1/deployment_runs` returns for each run. Its fields are:

- `type`, always `"deployment_run"`
- `id`, a unique identifier of the form `drun_...`
- `agent`, a snapshot of the agent at fire time
- `created_at`, the time the run record was persisted
- `deployment_id`, the deployment that produced the run
- `error` and `session_id`, the outcome of session creation
- `trigger_context`, what triggered the run